**Q: I need a Claude Managed Agent to run every morning. Should I write a cron job that creates a session and sends the first event?**

Claude Managed Agents has a feature for this called a deployment, and it replaces the per-session kickoff entirely. Create one with `deployments.create()`, passing two things:

- `schedule`, which sets when it fires
- `initial_events`, the events that start the work

Each time the deployment fires, it creates the session autonomously. Your own code doesn't need to call `sessions.create()` or send a kickoff event every morning, so the external cron job isn't required. Kicking off sessions yourself remains the approach for runs triggered by a person or an event.